A deployment of Claude for Microsoft 365 in Claude for Government, made from the Microsoft 365 admin center, can take up to 24 hours to reach every assigned user. Users may also need to restart the Office application before the add-in appears. Claude for Microsoft 365 opens Claude in a pane beside the file being edited in Excel, Word, or PowerPoint, and in Claude for Government it is in early access.